**My understanding is that archived agents are left out of `anthropic_beta_agents` results unless I opt in. Is that right?**

Yes. The `anthropic_beta_agents` data source in the Anthropic Terraform provider (public beta) has a Boolean argument, `include_archived`, that defaults to false. Set it to true to have archived Claude Managed Agents agents included in `items`. You can then tell them apart by each agent's `archived_at` attribute, a String that gives when the agent was archived and is null if it is not archived.

```hcl
data "anthropic_beta_agents" "everything" {
  include_archived = true
}

output "archived_ids" {
  value = [for a in data.anthropic_beta_agents.everything.items : a.id if a.archived_at != null]
}
```